Prefix checks belong to preserved thinking in the Claude API, and they concern edits made to earlier turns of a conversation. Two things about them depend on the model: which edits get checked, and what a failed check does. There are two outcomes for an application to handle. The model-by-model behavior and the handling for both outcomes are documented at `https://platform.claude.com/docs/en/build-with-claude/preserved-thinking/prefix-checks.md`.